**ADMX template and Profile Manifest exports**

The ADMX template (`.zip`) and the Profile Manifest (`.plist`) are the two schema-only templates in the **Export** menu of Claude Desktop's in-app configuration window for third-party inference. Schema-only means the values are entered in another tool. The ADMX template is for Intune or Group Policy, and you type the values in the management console. The Profile Manifest is for a profile editor such as iMazing Profile Editor or ProfileCreator, where you enter values to build the profile that your MDM (mobile device management) system installs.